**Late results: where cache invalidation starts**

A late result is a later `tool_result` for a call first answered with `status: "running"`, as async tools on the Claude Messages API allow. Its effect on the prompt cache depends on what came before it:

| Sent after | Cache effect |
| --- | --- |
| An ordinary response | Usually none, because it goes at the end of `messages` |
| An empty or left-out response | Can invalidate from the previous result on |
| A response that ends at a `compaction` block (right after it) | Can invalidate from the call's latest result before the block on |